The complete workflow of Skill 9, the meta-framework of the scientific-problem-selection skill in Anthropic's Bio-Research plugin, begins with a vague idea or area of interest and has each skill produce a document in order:

- Skill 1: Problem Ideation Document
- Skill 2: Risk Assessment Matrix
- Skill 3: Impact Assessment Document
- Skill 4: Parameter Strategy Document
- Skill 5: Decision Tree Map
- Skill 6: Adversity Playbook
- Skill 7: Problem Inversion Analysis (if needed)
- Skill 8: Integrated Project Plan plus Communication Materials

Its intended endpoint is a "Comprehensive, rigorous project ready to execute."